A business that serves its own customers with Claude may have a customer who wants to hold the storage bucket for safety data in Amazon S3 or Google Cloud Storage. Either service works, and the customer may add their own key or go without one, since that key is optional. This arrangement is the customer's own bucket option in Enterprise Frontier Safeguards (EFS).